**Finding a parent channel's identifier**

The identifier of a parent channel begins with `slch_` and is provided through a read-only string attribute called `slack_channel_id`. In the Anthropic Terraform provider, which is a public beta, that attribute is the only one inside the `slack_parent_channel` source of the `anthropic_beta_claude_tag_slack_workspace` resource, which represents a Slack workspace the organization has connected. The resource's `sources` schema includes this source under its model, instructions and guest policy entries:

```text
sources.model.slack_parent_channel
sources.instructions.slack_parent_channel
sources.guest_policy.slack_parent_channel
```